**Model access on Google Cloud's Agent Platform and Microsoft Foundry**

Claude Code GitHub Actions has a model-access prerequisite for each cloud provider. Google Cloud's Agent Platform, selected with `use_vertex: "true"`, requires a project that has the Agent Platform API enabled and that has access to Claude models. Microsoft Foundry, selected with `use_foundry: "true"`, requires a Foundry resource containing a Claude model deployment. Have the matching one in place for the workflow to route inference through that provider rather than through the Claude API.